Sometimes you want a second Claude Code session that already knows the whole conversation so far and has the same setup: identical model, effort level, and permission mode, plus the directories and "don't ask again" grants added along the way. Your original session continues running, and the duplicate works in the background with a separate row in agent view, which is in research preview and must be turned on for this behavior. The command that makes such a duplicate is `/fork`.